The Salesforce marketplace preset in third-party (3P) deployments of Claude Desktop was changed in v19.28495.1, released on 2026-12-15. From that version, the preset pointed to Salesforce's generally available plugin. An entry that an administrator had saved earlier needed a manual edit: the value `claude-prod` had to be changed to `claude-prod-ga`.